Per-token comparison is biased against newer Claude models by construction. Starting with Claude 4.7, a given text costs about 30% more tokens than it does on older models, so the newer models look more expensive when tokens are the unit. The right measure for an upgrade decision on the Claude Platform is cost per solved task, which counts what was spent, failed attempts included, for each task actually completed.